After an apply of `anthropic_beta_claude_tag_slack_channel` with a sparse Terraform configuration, the channel may have lost its stored `instructions`, `model`, `enabled`, `environment_id` and `guest_policy` while its reply mode is unchanged. That is the expected result in Claude Tag (beta API, Claude Enterprise organizations only). Terraform clears those five settings when they are omitted, and an omitted `reply_mode` keeps the value it had.